# The F6 key in Claude's artifact editors

Claude Docs, Claude Slides, and Claude Design all respond to F6, but the key has one job in decks and designs and a narrower job in docs.

The Slides and Design editors are split into areas, for example a toolbar, the slide or canvas, and the properties panel. F6 advances to the next area, and Shift+F6 returns to the previous one.

In Claude Docs, the destination depends on the text. With text selected, F6 moves focus (the target of the next key press) to the formatting toolbar. With the cursor in a table or a code block, it moves to that element's "More actions" button. Escape or Tab leads back to the text. Shift doesn't work with F6 in a doc.

| | Slides and Design | Docs |
|---|---|---|
| F6 | Next area | Formatting toolbar or "More actions" |
| Shift+F6 | Previous area | Doesn't work |

An alternative exists because certain browsers keep F6 for their own toolbars. Each editor accepts Cmd+F6 on Mac and Ctrl+F6 on Windows, which is the combination to try when F6 alone has no effect. In Slides and Design it can be combined with Shift, just as F6 can.

Mac laptops add one more consideration. If the top row controls brightness and volume, function keys need Fn held down, giving Fn+F6 or Fn+Shift+F10. Fn also supplies keys those keyboards lack: with the Left, Right, Up, and Down arrows it produces Home, End, Page Up, and Page Down, in that order.